When is it time to move a self-hosted Claude Managed Agents server to 4 vCPUs and 8 GiB of memory, or 9 GiB with the Files API? Look at concurrency rather than at the total number of agents that a run starts over its life. The recommendation is tied to dynamic workflow runs (a beta feature) that frequently have close to the server's maximum number of workflow agents active together. That maximum is 128 per server under the default `scheduler.max_concurrent_turns`.